**Worked Example: Resolving Manifest Conventions for `pitch-agent`**

The `pitch-agent` template in Anthropic's anthropics/financial-services repository belongs to the investment-banking vertical. It turns comps, precedents and an LBO into a branded pitch deck. This example applies the repository's `agent.yaml` conventions to the slug `pitch-agent` and follows what the deploy script does with them. Field names in these manifests are the real ones from `POST /v1/agents`, the Claude Managed Agents endpoint, and the shorthand values are conveniences.

```yaml
system: {file: ../../plugins/agent-plugins/pitch-agent/agents/pitch-agent.md, append: "..."}
skills: [{from_plugin: ../../plugins/agent-plugins/pitch-agent}]
callable_agents: [{manifest: ./subagents/x.yaml}]
```

**The `system` line.** The script inlines the file's contents, adds the `append` text and yields `system: "<inlined contents + append>"`. Had the manifest used `system: {text: "..."}`, the result would be `system: "<text>"`.

**The `skills` line.** With `from_plugin`, every `skills/*` under the directory is uploaded, producing `[{type: custom, skill_id: ...}, ...]`. The alternative form, `skills: [{path: ../../...}]`, resolves to `skills: [{type: custom, skill_id: <uploaded-id>}]`.

**The `callable_agents` line.** A worker's manifest, shown with the placeholder name `x.yaml`, resolves to `{type: agent, id: <created-id>, version: latest}`. The template's leaf workers, the subagents it calls, are researcher, modeler and deck-writer. Among them, deck-writer alone has the `Write` tool.

Once deployed, the agent is directed with a steering event in this pattern:

```
Build pitch book: <target> / <acquirer>, thesis: <text>
```